**Our identity provider has groups inside groups. If I share a Claude Enterprise skill with the parent group, everyone in the subgroups gets it too, right?**

That belief is mistaken. For skill sharing with groups on Claude Enterprise, which Anthropic released in beta on August 13, 2026, only a group's direct members count. Nested groups coming from your identity provider are ignored, so a person who belongs only to a subgroup does not gain access through the parent.

The groups available for sharing are the same ones your organization already uses. Access to the shared skill tracks each group's membership as it changes: someone added as a direct member gains access through that group, and someone removed no longer has it through that group.